**Preparing a lesson with a sketch alongside**

While a teacher figures out how to teach a concept, Claude can sketch at the same time, with the visual streaming in during the exchange. The sketch supports the teacher's own thinking during prep first, and it can serve for teaching if developed further. Among Claude Academy's tasks to try, this one is titled "Bring your whiteboard lesson to life."